# Decision guide: who approves what for official MCP SDKs

Decisions about the official Model Context Protocol (MCP) SDKs are split among the SDK Working Group (WG), its Leads, the maintainers of each SDK, and the Core Maintainers. Find the decision below to see who holds it.

| You want to | Who decides |
| - | - |
| Cut a release, choose a version, or design an API in one SDK | That SDK's maintainers, autonomously |
| Move an SDK to a higher tier, or relegate it | WG consensus |
| Change the tiering criteria | WG consensus, then Core Maintainer approval |
| Add a new official SDK or retire an existing one | WG consensus, then Core Maintainer approval |
| Reschedule a meeting or reprioritize a proposal in the group | WG Leads, autonomously |
| Expand the group's scope | Core Maintainer approval is required |
| Approve a WG Member | WG Member sponsors |

Two of these rows are easy to confuse. The SDK Working Group operates the SDK Tiering System, meaning that it reviews advancement requests, applies relegation criteria, and maintains the published tier assignments. Applying the criteria to a particular SDK ends with the group's consensus. Rewriting the criteria takes the further step of Core Maintainer approval.

To put names to the roles, start with MAINTAINERS.md in the modelcontextprotocol/modelcontextprotocol repository, which lists each SDK's maintainers. They also handle issue triage and PR review for their SDK. Every maintainer of an official SDK is a WG Member by default, and the corresponding roles are recorded in the modelcontextprotocol/access repository. The group's Lead is Felix Weinberger (@felixweinberger on GitHub), who is with Anthropic and whose term is ongoing.